Now and then a ticket at a costume rental company reaches the help desk with a blank category and a blank summary, and no log entry explains it. One possible cause is that Claude declined the request and the parser ran anyway.

A Messages API response signals this through its stop reason, which equals `"refusal"` for a declined request. Such a response has no complete text to parse, so Anthropic's deployed Python classifier tests for it before any extraction and stops with an error:

```python
message = client.messages.create(
    model="claude-haiku-5-5",
    max_tokens=2048,
    output_config={"effort": "low"},
    messages=[{"role": "user", "content": classification_prompt}],
    stream=False,
)
if message.stop_reason == "refusal":
    raise RuntimeError("Claude declined to classify this ticket.")
```

This is the deployment behavior for the Claude Haiku 5.5 router. The evaluation version of the function differs: it scores a refusal as a wrong classification so the test run continues.